A valuation reviewer at an accounting firm finds that a client's model divides by the basic share count. The company has granted many employee stock awards and also owes pensions. She needs to know what a careful per-share figure should include.

Anthropic's dcf-model skill, in the model-builder plugin of the anthropics/financial-services GitHub repository, lists critical adjustments for moving from enterprise value to equity value in a discounted cash flow model. It tells Claude to use diluted shares for the implied price per share. That count includes options, RSUs (restricted stock units) and convertible securities. The skill also names other adjustments to make if applicable:

- Minority interests
- Pension liabilities
- Operating lease obligations

For this client, the reviewer would ask for the diluted count in place of the basic one and for an adjustment for pension liabilities. She would also check whether minority interests or operating leases apply.